# From Comparison to Verdict: The Order of Files in modernize-verify

Steps 4 and 5 of `/code-modernization:modernize-verify`, from the Code Modernization plugin, produce their files in a fixed order. `$system` is the system name and `$module` an optional module.

**First, the development comparison.** If `analysis/$system/equivalence/cases.json` exists, Claude re-runs the new side (`new.command` names the script when one was recorded) and runs:

```
python3 "${CLAUDE_PLUGIN_ROOT}/scripts/compare.py" analysis/$system/equivalence/cases.json --out analysis/$system/EQUIVALENCE.json
```

Several modules mean one run per module, with `cases.json` and `fresh-cases.json` kept in `analysis/$system/equivalence/<module>/`. The `--out` file serves only the report; the proof pack judges the cases files directly.

**Second, the fresh outputs.** For inputs development never used, real outputs, not just status lines, are saved in `fresh/legacy/<id>/` and `fresh/new/<id>/` and listed in `fresh-cases.json` with `id`, `input`, `title`, `legacy`, `new` and `mask`, paths relative to that file's folder. Writing is confined to `analysis/$system/equivalence/fresh/`, plus `fresh-cases.json` and `FRESH_EQUIVALENCE.json` beside it.

**Third, the record.** `analysis/$system/equivalence/test-runs.json` is written once, in paths and words only, with `date`, `legacy`, `leftOut`, `suites` and `canaries`. Every suite and canary needs a `junit` or `log` path, since an unparseable file is no evidence.

**Fourth, the pack.**

```
python3 "${CLAUDE_PLUGIN_ROOT}/scripts/proof_pack.py" $system $module
```

Without `$module` it covers all modules. It writes `analysis/$system/VERIFICATION.md` and `VERIFICATION.json`; exit 1 means only "not PROVEN". The pack checks file times against `PREFLIGHT.md` to confirm `legacy/` is untouched, without a version-control tool, and lists the brief's unticked §7 questions and exit criteria, which a person decides and Claude never ticks.

**Last, the presentation.** The user sees each module's verdict, the reasons verbatim, a rewrite's P0 rule table, unjudged test-tooling folders, what the proof does not prove, and the blank sign-off block. Claude neither softens a reason nor alters a verdict; it states any disagreement with a rule and leaves the file unchanged.